The Claude API's Delete chat compliance endpoint can be called with curl. The command below puts the chat ID in the URL, sets the method to DELETE, sends `anthropic-version: 2026-10-21`, and passes the compliance API key as a Bearer token in the `Authorization` header. Running it deletes the chat permanently, with no undo.

```bash
curl https://api.anthropic.com/v1/compliance/apps/chats/$CLAUDE_CHAT_ID \
    -X DELETE \
    -H 'anthropic-version: 2026-10-21' \
    -H "Authorization: Bearer $ANTHROPIC_COMPLIANCE_API_KEY"
```